A five-person data team wants to try Claude on their desktops against their Google Cloud project this week. Their lead, Amara, already has a JSON key for a service account.

For a single-team proof of concept, Claude Desktop on 3P accepts a service-account key for Google Cloud's Agent Platform (formerly Vertex AI). With the **Vertex AI** provider selected, Amara fills in the **Vertex AI credentials** card:

- Credential kind: **Cloud vendor profile**
- GCP project ID: `your-gcp-project`
- GCP region: for example `us-east5`
- GCP credentials file path: `/path/to/sa-key.json`
- Vertex AI base URL: optional

The Google OAuth fields are hidden for this credential kind. The key file must be on each device. It is a long-lived shared secret with no per-user identity in Cloud Audit Logs, so it is not recommended for broad rollout.